**Is it harmless to leave the trial group's setting behind?**

*Our Claude Enterprise plugin trial is over and I'm about to make the plugin `required` for the whole company. I'd rather not touch the Pilot group's `available` setting. Fine?*

Leaving it would exempt the testers. A group's installation setting replaces the organization-wide value for that group's members and does not add to it, so Pilot members would get `available` (installable on request) while members outside any group holding a setting get `required`.

In the Plugins API, set the organization-wide value first, then remove the group's setting:

```
POST /v1/organizations/plugins/{plugin_id}/installation_settings/{target}
DELETE /v1/organizations/plugins/{plugin_id}/installation_settings/{target}
```